**Q: I'm logging `duration_ms` from a Claude Code hook. That number includes the time a user spent deciding on the permission prompt, doesn't it?**

A: No, that time is left out. The `duration_ms` field is the tool's execution time, and it excludes both permission prompts and PreToolUse hooks. Claude Code has included the field since version 2.1.119 in the inputs to two hook events, `PostToolUse` and `PostToolUseFailure`. A user who is slow to answer a permission prompt therefore won't inflate the figure you log, and neither will a slow PreToolUse hook.